**Q: Honestly torn here. Should our product's Claude plugin be a connector, skills, or both? What do most teams end up doing?**

Both is the common choice. Most Claude plugins built for a product pair an MCP connector with skills, because the two do different jobs: the connector lets Claude reach the product, and the skills get Claude to use it as you intend. Since everything in a plugin is packaged together, a single listing gives people all of it. There is an exception worth checking first. If your connector exposes just a few well-named tools that Claude can use without guidance, it may not need skills at all.